The `post-session` lifecycle hook on a Claude Code self-hosted runner fires when a session that spawned a child process ends. It can't fire when the runner itself terminates abruptly, as in a VM preemption or a power loss. If you need guarantees against abrupt termination, take periodic snapshots from inside the session with a Claude Code `PostToolUse` hook instead. Self-hosted environments are in public beta on Team and Enterprise plans.